**`limit` in List Project Tag Keys**

`limit` is an optional numeric query parameter of List Project Tag Keys, the Claude Admin API endpoint at `GET /v1/organizations/apps/project_tag_keys`. It sets how many tag keys are returned per page. When it is omitted, the value is `20`. The smallest allowed value is `1` and the largest is `1000`. This endpoint is part of the Admin API for project tags, in beta for eligible Claude Enterprise organizations.